**`managed-agents-2026-04-01` in Archive Agent requests**

`managed-agents-2026-04-01` is the value of the `anthropic-beta` header in the example requests for Archive Agent, the beta Claude API endpoint that archives a Managed Agents agent. The examples pair it with the version header value `2026-10-21`:

```bash
-H 'anthropic-version: 2026-10-21' \
-H 'anthropic-beta: managed-agents-2026-04-01'
```

The same pair appears in the examples for the Claude API, Claude Platform on AWS and Google Cloud (Anthropic managed).